The inbox stayed quiet, but the console told another story. A developer maintaining a wine distributor's order-processing agents opened the console on the company's self-hosted Claude Managed Agents server and found a fresh high-risk session from the daily review. No alert had reached anyone.

That review is risk detection, in which Claude examines agent sessions every day and emails the team when a daily check finds new high-risk sessions. Anthropic's risk detection troubleshooting guide, at https://platform.claude.com/docs/en/managed-agents/self-hosted/risk-detection/troubleshooting, explains how to fix an email that didn't arrive, so it matches this symptom directly.

Two facts are worth confirming first. Alerts depend on a mail server, which is connected once by configuring the self-hosted server for email. The alert also concerns new high-risk sessions or a paused agent. A medium-risk session, where the agent tried something risky and was blocked, still deserves the developer's review.